**`.claude/my-plugin.local.json`**

`.claude/my-plugin.local.json` is the sample configuration file for the Configuration-Driven Hooks pattern in the plugin-dev hook-development reference for Claude Code. It shows three keys: `strictMode`, a boolean; `maxFileSize`, a number; and `allowedPaths`, an array of paths.

```json
{
  "strictMode": true,
  "maxFileSize": 500000,
  "allowedPaths": ["/tmp", "/home/user/projects"]
}
```

The example hook script that accompanies the file reads just `strictMode` and `maxFileSize`. Although `allowedPaths` appears in the JSON, that script never queries it.